# How Claude Code finds an MCP server's authorization server and chooses scopes

Before Claude Code can sign in to a remote MCP (Model Context Protocol) server with OAuth, it needs metadata describing the authorization server, the service that issues tokens. It also needs a list of scopes, the named permissions it requests.

**Default discovery.** Claude Code tries two locations in order. It starts with RFC 9728 Protected Resource Metadata at `/.well-known/oauth-protected-resource`, and its fallback is RFC 8414 authorization server metadata at `/.well-known/oauth-authorization-server`. A custom server whose `WWW-Authenticate` header points to its authorization server is discovered automatically, like any other remote server.

**Overriding discovery.** Two situations call for skipping that chain: the server's standard endpoints return errors, or you want discovery to go through an internal proxy. Put `authServerMetadataUrl` in the server's `oauth` object in `.mcp.json`. Only an `https://` URL is allowed.

```json
{
  "mcpServers": {
    "my-server": {
      "type": "http",
      "url": "https://mcp.example.com/mcp",
      "oauth": {
        "authServerMetadataUrl": "https://auth.example.com/.well-known/openid-configuration"
      }
    }
  }
}
```

**Which scopes get requested.** The answer depends on what you configured:

| Configuration | Requested scopes |
| :- | :- |
| `oauth.scopes` is set | The pinned list, which wins over `authServerMetadataUrl` and over scopes discovered at `/.well-known` |
| `authServerMetadataUrl` without `oauth.scopes` | The `scopes_supported` in that metadata, which overrides what the upstream server advertises |
| Neither is set | The set the MCP server determines; Claude Code doesn't request the full `scopes_supported` catalog from automatically discovered metadata |

The middle row has a side effect: overriding discovery also changes the requested scopes. When the authorization server advertises more than you want to grant, `oauth.scopes` is the supported way to hold the server to an approved subset. Write it as one space-separated string in the RFC 6749 §3.3 `scope` format, such as `"channels:read chat:write search:read"`.